An open-source maintainer wants her sandboxed build scripts to fetch code, and the simplest step seems to be approving the whole code-hosting site. Before doing so, she asks what could leak. The README of Anthropic Sandbox Runtime (srt) carries a warning on this point: allowing broad domains like `github.com` may allow data exfiltration, meaning data being sent out of the sandbox. With `github.com` allowed, for example, a process can push to any repository. The same warning adds that in some cases it may be possible to bypass the network filtering through domain fronting. srt filters by domain and does not otherwise inspect the traffic crossing its proxy, so the maintainer has to weigh these risks herself before adding a broad entry to `allowedDomains`.